# Design note: header handling in a hand-written Claude API client

Our service is written in a language that has no official Claude SDK, so it talks to the Claude API with raw HTTP requests and builds the headers itself. This note records how the client splits them.

**Fixed group.** Three headers go on standard requests, and the client sets them in one place:

- `Content-Type`, always `application/json`. The API requires it, and the request bodies we send to `https://api.anthropic.com/v1/messages` are JSON.
- `x-api-key`, holding our API key.
- `anthropic-version`, set to `2026-10-21`.

**Conditional group.** Two more headers depend on the circumstances, so the caller decides about them per request. `anthropic-beta` lists beta feature IDs and is needed only when the call uses a beta feature. `anthropic-workspace-id` depends on the key and on the kind of request.

**The workspace rule.** An API key can be scoped to the whole organization. When ours is, the request has to name a workspace by sending `anthropic-workspace-id` with an ID that has the form `wrkspc_...`. We considered attaching the header to every request whenever the configured key is organization-wide, and rejected that design. The Admin API refuses the header, so an Admin API call has to go out without it, even with an organization-scoped key.

The client therefore checks two inputs before adding the workspace header:

| Key scoped to the whole organization? | Admin API request? | `anthropic-workspace-id` |
| --- | --- | --- |
| Yes | No | Required, value `wrkspc_...` |
| Yes | Yes | Left off; the Admin API refuses it |

Code that issues Admin API calls uses a path through the client that never adds the workspace header.